**A Claude Code mod's pane never appears after the call runs**

When a Claude Code mod asks for a pane, the call completes and nothing shows up, inspect what the call returned. Opening the pane from a command or a button, or switching to a wider terminal, solves one of the cases. You can recognize that case in the `$.ui.open` result: `isPlaced` is `false` and `reason` begins with `unasked below`. Other causes put different words at the start of `reason`.